# Before and after: Anthropic's four 2.0.0 releases

Four Anthropic tools begin using Claude API version `2026-10-21` at the same number, 2.0.0: the Python SDK, the Ruby SDK, the Go SDK and the `ant` command-line tool. They differ in whether the upgrade changes the name you install.

| Tool | Name before 2.0.0 | Name at 2.0.0 |
|---|---|---|
| Python package | `anthropic` | `anthropic` |
| Ruby gem | `anthropic` | `anthropic` |
| Go SDK module | `github.com/anthropics/anthropic-sdk-go` | `github.com/anthropics/anthropic-sdk-go/v2` |
| `ant` CLI module | `github.com/anthropics/anthropic-cli` | `github.com/anthropics/anthropic-cli/v2` |

The two renamed rows follow a rule of the Go language: once a module reaches major version 2, its path has to end in that version.

For the Go SDK, the new path reaches into application code, because every import of the module and its packages changes:

```go
// Before
import "github.com/anthropics/anthropic-sdk-go/option"

// After
import "github.com/anthropics/anthropic-sdk-go/v2/option"
```

Once all imports are edited, fetch the module with `go get github.com/anthropics/anthropic-sdk-go/v2`.

For the CLI, the new path matters only to people who install through Go:

```bash
# Before
go install 'github.com/anthropics/anthropic-cli/cmd/ant@latest'

# After
go install 'github.com/anthropics/anthropic-cli/v2/cmd/ant@latest'
```

Running the "before" line is the mistake to watch for. It finishes quietly, with no error or warning, and leaves you on the latest v1 release. The Homebrew command and the release downloads did not change, so those users upgrade to 2.0.0 as they always have.

One group should not install these SDK releases yet: code that calls a model numbered 4.6 or lower on Amazon Bedrock, where `2026-10-21` covers only Claude 4.7 and later models.